Pretrained LLMs (large language models) are first trained on unlabeled text. These base models are not inherently good at following instructions or answering questions. Claude differs from them because it has undergone additional training and fine-tuning, including RLHF (reinforcement learning from human feedback), which makes it more capable at a variety of tasks. A reference answer in the evaluation set of the Claude Cookbook guide "Retrieval augmented generation", published July 2, 2024, draws this contrast.